**Briefing: Where Escalation Appears in Claude's Legal Plugin**

**Subject.** Legal is a Claude marketplace plugin (claude.com/marketplace/plugins/legal) for in-house legal teams. It is meant to speed up contract review, NDA triage and compliance workflows, and it also assists with drafting legal briefs, organizing precedent research and managing institutional knowledge. Escalation comes up in three places in its description.

**1. Triggers in the playbook.** An organization configures its playbook in a local settings file. Along with standard positions and acceptable ranges, that file defines escalation triggers, so the organization sets these for itself.

**2. Checks on templated replies.** The `/respond` command creates templated responses for common inquiries, with data subject requests and discovery holds given as examples. The `legal-response` skill generates its answer from configured templates. Because some situations shouldn't get a templated reply, the skill has built-in escalation checks for them.

**3. Criteria in risk assessment.** The `legal-risk-assessment` skill assesses legal risks and classifies them with a severity-by-likelihood framework, and that framework comes with escalation criteria. Lawyers can use it when evaluating contract risk, when assessing deal exposure or when classifying issues by severity.

**Standing condition.** Separate from these three mechanisms, the plugin's listing says: "All outputs should be reviewed by licensed attorneys." The instruction covers every output, whether or not an escalation trigger, check or criterion applied to it.